An Admin API key will not work for adding a service account to a workspace through the Claude API. The credential has to be an OAuth access token whose scope is `org:admin`, obtained either by running `ant auth login --scope org:admin` or through a workload identity federation rule. This requirement applies to Create Service Account Workspace Member, the endpoint at `POST /v1/organizations/workspaces/{workspace_id}/service_accounts`.